**Send Events across the Claude API, AWS and Google Cloud**

Send Events, the beta Claude Managed Agents endpoint, takes an identical JSON body in Anthropic's examples for the Claude API, Claude Platform on AWS and Google Cloud (Anthropic managed): an `events` array holding a `user.message` event.

```json
{"events": [{"content": [{"text": "Where is my order #1234?", "type": "text"}], "type": "user.message"}]}
```

The URL, authentication and workspace identification vary. The Claude API call uses an Anthropic API key and names no workspace. The AWS call uses SigV4 signing and an `anthropic-workspace-id` header. The Google Cloud call uses a Google access token and puts the workspace ID in the path.